A contractor hired by a small engineering firm drafts a gateway rule so that staff can use only the firm's Claude account at work. Her draft matches claude.ai alone and leaves encrypted traffic uninspected. She asks whether that is enough.

It isn't. The rule for Tenant Restrictions, available to Enterprise plans and Console organizations, injects the `anthropic-allowed-org-ids` header on traffic to four domains: claude.ai, api.anthropic.com, claude.com and anthropic.com. TLS inspection is required. Her rule should look like this:

```
Rule: Claude Tenant Restriction
Application: claude.ai, api.anthropic.com, claude.com, anthropic.com
Action: Inject Header
Header Name: anthropic-allowed-org-ids
Header Value: <your-org-uuid>
TLS Inspection: Required
```

The header value is the firm's organization UUID, or a comma-delimited list without spaces when several organizations are allowed. Anthropic validates the header and blocks organizations outside the list.